**Design note: Claude API access for three Azure services in one Entra tenant**

*Context.* An ingestion job, a summarizer and a support bot share a Microsoft Entra tenant. Each has its own managed identity and reaches the Claude API through Workload Identity Federation, which exchanges an Entra-issued JWT for a short-lived Anthropic access token. A federation rule decides which JWTs qualify.

*Rejected: one tenant-wide rule.* Matching only `audience` and `tid` looks economical, but any identity in the tenant can request a token for the registered Claude API audience. Those two fields therefore do not single out a workload. Without an `oid` (or `azp`/`appid`) match, the rule would admit every managed identity and service principal in the tenant.

*Chosen: three rules, one per identity.* The summarizer's rule looks like this:

```json
{
  "name": "azure-summarizer",
  "issuer_id": "fdis_...",
  "match": {
    "audience": "<APP_ID>",
    "claims": {
      "oid": "<SUMMARIZER_OBJECT_ID>",
      "tid": "<TENANT_ID>"
    }
  },
  "target": {
    "type": "service_account",
    "service_account_id": "svac_..."
  },
  "workspace_id": "wrkspc_...",
  "oauth_scope": "workspace:developer",
  "token_lifetime_seconds": 600
}
```

*Reasons for each choice.*

- `claims.oid` holds the managed identity's complete object ID as an exact value. A `subject_prefix` set to the same full ID is equivalent, and the Claude Console wizard fills in both. Wildcard and partial-GUID prefixes are ruled out because they match more identities than intended.
- `claims.tid` repeats what the issuer URL already pins. It is defense in depth: if someone edits the issuer record later, the rule still demands this tenant.
- Separate rules make revocation selective. Cutting off the support bot leaves the ingestion job and the summarizer running, which a single rule authorizing all three could not do.